Roughly 30 percent more tokens for the very same text is the expected result of switching Messages API code from Claude Haiku 4.5 to Claude Haiku 5.5. The precise amount varies with content, so two prompts can grow by different percentages. Request, response, and streaming event structures keep their shape across the switch. The cause is the tokenizer: Claude Haiku 5.5 uses the same one as Claude 4.7 and later models, and every model on that tokenizer shows this increase.